Session events are the means of following an agent's progress in Claude Managed Agents. They take that role because the display setting for progress updates, the short notes that supported Claude models write between tool calls, is not available in that product. The setting is `thinking.display: "updates"` (beta `thinking-display-updates-2026-08-18`), and it is offered only on the Messages API. A Managed Agents agent has no `thinking` field, so it has no display setting.